In a chat application, a user may type "also compare it with last year" while your code is still running a tool for Claude. If the pending Claude API response combines that client tool call with a server tool call, hold the new text. Return only the `tool_result` blocks, since anything else in that follow-up makes the request fail. When the turn has completed, deliver the queued text as its own separate user message.